**Missing or empty classifier output on a pull request**

A rule that lacks a `verdict`, or whose `paths` don't cover the changed file, is what to check for when your classifier never appears on a pull request in Claude Approvals. The other symptom is a classifier that is listed but has no result. In that case, let the run's time limit expire first. An approval or a change request from someone then prompts Approvals to evaluate again, which is when the answer shows on the classifier's line. Organizations on Team and Enterprise plans can use Claude Approvals in public beta.